# Briefing: PyPI Size Limits on `claude-agent-sdk`

PyPI applies two size limits to `claude-agent-sdk`, the package of the Claude Agent SDK for Python. One limits each file, the other limits the whole project, and the release's publish job responds to them differently.

**Per-file limit: 250 MiB.** PyPI rejects any file of this project above 250 MiB. The limit was raised from the default of 100 MiB in pypi/support#12263. A wheel (a platform-specific built package) that exceeds it does not stop the release. The publish job omits that wheel, shows a warning on the run, and goes on to publish the other wheels and the sdist, the source distribution. The omitted wheel remains in the run's build artifacts. Two cases still fail the release: the sdist is over the limit, or every wheel is.

**Effect on users.** The wheels carry a bundled Claude Code CLI, and the sdist does not. On a platform whose wheel was left out, `pip install` gets the sdist, so the SDK there relies on a separately installed Claude Code. Claude Code can be installed on its own with:

```bash
curl -fsSL https://claude.ai/install.sh | bash
```

**Project cap: 150 GiB.** The total size of the project on PyPI is capped at 150 GiB, up from 50 GiB after pypi/support#12262. Here the publish job refuses the release as a whole: if the release would take the project past 95% of the cap, the job stops it before anything is uploaded.